**Q: TRES Finance ledger URL: how do I point it at a saved filter? Any plain string params?**

Use `savedFilters`, which takes one saved-filter ID. The tres-ledger-link skill in the TRES Finance plugin for Claude Code lists it among three single-value parameters for the ledger's Transactions tab. The other two are `description` and `globalSearch`, and each of them accepts a single string. Values are URL-encoded, so a space becomes `%20`.

The skill's worked example for a specific saved filter is this URL, where `<subdomain>` stands for the organization's subdomain and `12345` is the filter's ID:

```
https://<subdomain>.tres.finance/ledger?savedFilters=12345
```